**Troubleshooting: Claude is silent in a channel shared across an Enterprise Grid**

*Applies to the Claude Tag API, in beta for Claude Enterprise organizations.*

**Symptom.** A `GET` read with `include_inherited` set to `true`, which returns values after inheritance, shows `enabled` as `true` for a Slack channel. Claude still doesn't answer.

**Check where the `true` came from.** Look at the entry for `enabled` in `sources`. The type `slack_grid_channel` means that the value was stored for this same channel under a different workspace of the Grid. Such a `true` overrides the organization's Slack defaults only when neither the channel nor its own workspace sets `enabled`, and it is the only setting that travels this way. The API reports it, but in channels shared across workspaces Claude might go by the Slack defaults alone. No response field shows this. An organization owner can view those defaults in claude.ai.

**Check the guest policy.** Under `{"type": "restrict"}`, which is also the value when no level sets one, Claude doesn't answer anyone while a Slack guest is in the channel. An empty guest list doesn't rule this out: for Grid-shared and Slack Connect channels, the guest restrictions can apply without any guest.

**Check the reply mode.** A channel on `automatic` depends on Claude reading it, and Claude can stop on its own once the channel is quiet or busy. The `always_awake` mode removes that behavior where it is available.

**If the diagnostic read fails.** A `503` on a read with inherited values means that a level was unreadable. Resend the request.